# Worked example: clearing Claude Desktop on 3P from a Windows laptop

An administrator needs to fully reset Claude Desktop on third-party (3P), the mode that keeps its conversations and settings on the device, on one Windows laptop. The laptop has Claude Desktop 20.24353.0, and its user also works in standard Claude Desktop.

She begins with a setting, not a deletion. She sets `disableDeepLinkRegistration` to `true` and asks the user to quit and reopen Claude Desktop. Without that step, the app's entries in the operating system could outlast both the folder cleanup and an uninstall.

Next on her list are the application-data directory and the `~/Claude/` user-files folder. Here she stops to talk with the user, for two reasons. Conversation history that exists only on this laptop can't be brought back. In addition, `~/Claude/` and `~/.claude/` hold standard Claude Desktop's files too, so deleting either folder removes that mode's files. Once the user agrees, she deletes the application-data directory and `~/Claude/`.

Windows can have further folders, so she checks whether these exist and deletes the ones she finds:

- `%APPDATA%\Claude-3p\`
- any folder in `%LOCALAPPDATA%` whose name is `Claude-3p.` followed by a date, where Claude Setup kept the user's earlier data

Finally she turns to data that the reset doesn't touch. Memory dumps that Windows made are still on the laptop. And because the version is 20.24353.0 or later, files that the user added to projects can sit in a `Claude/Projects` folder that the app created inside an allowed folder. Each needs its own removal.